**Finding licenses in the self-hosted sandbox images**

Anyone reviewing the licenses of self-hosted Claude Managed Agents sandboxes can find them in the images themselves. For the sandbox image, `cma-sandbox`, the list of Alpine packages and their licenses is `THIRD_PARTY_NOTICES`, the full license texts are in `licenses/`, and the licenses for `ant`, Go and the modules built into `ant` are in `ant/`, all under `/usr/share/doc/cma-sandbox`. For the dispatcher image, `cma-dispatcher`, the licenses of compiled-in Go modules are in `third_party/`, and the license of the `sandboxes/` directory is included too; look under `/usr/share/doc/cma-dispatcher`.